An internal Java tool at a publishing house drafts catalog blurbs with Claude. Its developers sign in differently: one exports an API key, another has an auth token, and a third logged in from the command line. The maintainer started writing branching code to check each case before building the client.

That code is unnecessary with the Anthropic Java SDK, because `AnthropicOkHttpClient.fromEnv()` resolves credentials from the environment itself. It works with `ANTHROPIC_API_KEY`, or `ANTHROPIC_AUTH_TOKEN`, or a profile created by `ant auth login`.

```java
import com.anthropic.client.AnthropicClient;
import com.anthropic.client.okhttp.AnthropicOkHttpClient;

AnthropicClient client = AnthropicOkHttpClient.fromEnv();
```

All three developers run this same line. The one with a key sets `ANTHROPIC_API_KEY`, the one with a token sets `ANTHROPIC_AUTH_TOKEN`, and the third relies on the `ant auth login` profile.